`RequestID` is the name under which the C# and Go SDKs expose the request ID on an error, once the Claude API has returned an error response. In Go, `errors.As()` fills a `*anthropic.Error` variable first:

```go
var apierr *anthropic.Error
if errors.As(err, &apierr) {
	fmt.Println(apierr.RequestID)
}
```

The remaining SDKs spell the accessor differently. TypeScript has `requestID`, Java has `requestId()`, PHP has `getRequestID()`, and Rust has `request_id()`. Python and Ruby errors both use `request_id`.